At a hardware store, a self-service kiosk explains appliance repairs step by step. Shoppers walk away because the screen stays blank until Claude has finished the whole answer. The developer wants the first steps to appear while the later ones are still being written.

The Claude Messages API can send a response piece by piece. Add `"stream": true` to the request that creates the Message:

```json
{
  "model": "claude-opus-5-6",
  "max_tokens": 1024,
  "stream": true,
  "messages": [{"role": "user", "content": "How do I replace a dishwasher door seal?"}]
}
```

The reply then comes as server-sent events (SSE) instead of one finished JSON object. Each event has a named type and JSON data. The kiosk appends the text from each `text_delta` inside a `content_block_delta` event, and the stream ends with a `message_stop` event.